# Five wrong assumptions about the async tools event loop

Each assumption below breaks a Python client for Claude Managed Agents sessions created with `async_tools={"type": "enabled"}`, a setting that lets the agent work on while tool calls are open. The Messages API's async tools are a separate feature.

**"A new stream catches me up."** `client.beta.sessions.events.stream(session.id)` sends nothing from the past. Open it first, then collect earlier events with `[e for e in client.beta.sessions.events.list(session.id) if e.processed_at]`. An event can show up in the history, on the stream and again after a reconnect, so keep a `seen` set keyed by `event.id`.

**"Every tool-use event is mine to execute."** The client runs code for `agent.custom_tool_use` only. An `agent.tool_use` or `agent.mcp_tool_use` event needs a confirmation when `evaluated_permission` is `ask`, and otherwise nothing.

**"Anything other than `deny` is safe to run."** A custom call whose permission is outside `allow`, `ask` and `deny` should stop the handler:

```python
raise RuntimeError(f"Not running {event.id}: its permission is {event.evaluated_permission}")
```

**"An error or an idle finishes the turn."** Scripts that the agent wrote to call tools can stay open after a `session.error`, so print `event.error.message` and continue. An idle at `requires_action` also means continue. The turn is over at `session.status_terminated` or at a `session.status_idle` with any other `stop_reason.type`. Along the way, print the `text` blocks of each `agent.message`, and report an idle's `stop_details.type`, when present, as an early stop such as a refusal.

**"A tool that crashed or printed nothing needs no reply."** The call would keep waiting. Send a `user.custom_tool_result` either way: "(no output)" with `is_error` False for an empty return, or `f"{call.name} failed: {error}"` with `is_error` True for an exception. The failure text reaches the agent.